A consultancy ships one PHP product to customers on different clouds, and Rafael decides the minimum SDK version. One customer uses Claude Platform on AWS, another uses Vertex in Europe, a third uses Bedrock Mantle, and the product has to upload files.

The Anthropic PHP SDK covered these needs in three releases:

- Version 0.14.0 (2026-04-10) added the Vertex EU region.
- Version 0.15.0 (2026-04-14) enabled upload methods in the client and switched the Bedrock Mantle client to use an auth header.
- Version 0.21.0 (2026-05-11) added an AWS client for Claude Platform on AWS.

The AWS client was the latest of these additions, so 0.21.0 is the lowest version that includes everything on Rafael's list. It is a separate client from the Bedrock Mantle client, which had been created in 0.11.0 (2026-04-07).